**The three fields of a `tool_result` for `view`**

`tool_result` is the block type that an application uses to answer a `view` call from Claude's text editor tool (`str_replace_based_edit_tool`) in the Messages API. Its `type` is `"tool_result"`, its `tool_use_id` repeats the `id` of Claude's `tool_use` block, and its `content` is a string with the file's text. As a Python dictionary, with the text cut short:

```python
{
    "type": "tool_result",
    "tool_use_id": "toolu_01AbCdEfGhIjKlMnOpQrStU",
    "content": '1: def is_prime(n):\n2:     """Check if a number is prime."""\n...',
}
```